A site reliability engineer works with Claude through Google Cloud (Anthropic managed) and is already signed in with `gcloud`. He wants to rename a registered encryption key and is unsure which address and credential to use.

For Google Cloud (Anthropic managed), Update External Key is reached through `claude.googleapis.com`, with the project in the URL and a bearer token printed by `gcloud`:

```bash
curl https://claude.googleapis.com/v1/projects/$ANTHROPIC_GOOGLE_CLOUD_PROJECT/locations/global/claudeOrganization/invoke/v1/organizations/external_keys/$EXTERNAL_KEY_ID \
    -H 'Content-Type: application/json' \
    -H 'anthropic-version: 2026-10-21' \
    -H "Authorization: Bearer $(gcloud auth application-default print-access-token)" \
    -d '{}'
```

He sets `ANTHROPIC_GOOGLE_CLOUD_PROJECT` and `EXTERNAL_KEY_ID`, then swaps `{}` for a body containing the new `display_name`. The call partially updates the external key config, leaving omitted fields alone. If the config holds a Google Cloud key, its provider and `key_name` cannot be changed at all.